**Emitting versus exporting in Anthropic SDK tracing**

Anthropic SDK OpenTelemetry tracing splits the work between two components. The SDK emits spans, the records of its requests and of the tool runner's tool uses, and it does so inside the developer's application. The application's OpenTelemetry exporter then sends those spans onward to the observability platform. The choice of exporter therefore decides where spans go: a console exporter prints them, while an OTLP exporter that points to the platform delivers them there.